**`provider_config.gcp`**

`provider_config.gcp` is the Google Cloud block on an item of the `anthropic_beta_external_storages` data source in the Anthropic Terraform provider. It holds three read-only String attributes. `bucket_name` is the bucket's name, given without `gs://`. `project_number` is the number of the Google Cloud project that holds the bucket. `region` is the bucket's Google Cloud region.